Eleanor, a technical writer in Leeds, drafts her longer Claude Code prompts in a word processor to catch typos, then pastes them into the terminal. She would prefer to see mistakes flagged where she types.

Claude Code's `spellcheck` setting underlines misspelled words in the prompt input as she types. It relies on a spell checker that she installs herself: aspell, hunspell, or ispell. Only the text in the input box is checked. The setting is unset by default, which means spell checking is off until she enables it.

After installing one of the three checkers, she adds this block to her user settings at `~/.claude/settings.json` (the key has user or managed scope):

```json
{
  "spellcheck": { "enabled": true, "language": "en_GB" }
}
```

The `language` value is passed to the checker as its dictionary name.